`--log-file <path>` mirrors the logs of the Claude Code self-hosted runner to a file, in addition to stdout and stderr. The file is created with `0600` permissions. The flag is unset by default, and `SELF_HOSTED_RUNNER_LOG_FILE` is its environment variable. It is required for `self-hosted-runner doctor` to tail logs locally. The runner executes Claude Code cloud sessions on your hosts; self-hosted environments are in public beta on Team and Enterprise plans.

```bash
claude self-hosted-runner --environment-secret-file /etc/runner/secret \
  --log-file /var/log/claude-runner.log
```